Two platforms and one API make up the listed support for being notified of major agent events without polling. The feature is webhooks, in beta as part of Claude Managed Agents. Its single listed API is Managed Agents, and the pair of platforms consists of Claude Platform on AWS and the Claude API.